**Who hosts the bucket in "customer-owned storage"?**

*New to this. A teammate mentioned customer-owned storage for Claude and said it has been GA for a while. Does Anthropic provision the bucket, or do we?*

You do, and it isn't GA. Customer-owned storage belongs to Enterprise Frontier Safeguards (EFS), which is in beta. With the feature set up, a workspace's Sealed Safety Data is kept in a bucket that you create in your own cloud account and then connect to Anthropic.

EFS is offered under your agreement with Anthropic, such as the Internal use only terms, the Commercial Terms of Service, and the Service Specific Terms. Those are the documents to read before you plan a rollout.